**`messageId` in `ListenerContext` calls**

`messageId` is a string field of the `Email` interface in the email-agent demo of `anthropics/claude-agent-sdk-demos`. The demo's TypeScript listener examples pass it whenever they call an email action on `ListenerContext`, the object given to every handler. Those actions include `archiveEmail`, `starEmail`, `markAsRead` and `addLabel`, each of which declares an `emailId: string` parameter.

```typescript
await context.starEmail(email.messageId);
await context.addLabel(email.messageId, "client-sent");
```